**Troubleshooting Claude Approvals in a GitHub merge queue**

Claude Approvals is the check that reports, from a repository's policy file, who has to approve a GitHub pull request.

**Queue entries wait for a check that never appears.**
The likely cause is that the Claude GitHub App's **Merge queues** permission hasn't been accepted. Without it, queue commits get no check at all, and GitHub holds entries on branches where the check is required. An owner of the GitHub organization has to accept the permission.

**The check on a queue commit is titled "Stamped for merge queue".**
This is expected. Approvals skips evaluation for commits that a merge queue creates and normally marks them as passed under this title.

**The title on a queue commit begins with "(observe mode)".**
The pull request's most recent evaluation ran in observe mode, without enforcement. The queue commit's check normally ends neutral in this situation, and GitHub treats neutral as a pass.

**A pull request merged through the queue without the approvals that the enforced policy asks for.**
Find out whether it was already open when you began enforcing. A pull request that was only observed keeps its neutral check, so queuing it before a rerun lets it merge without meeting the policy. After you turn on enforcement, rerun the **Claude Approvals** check on each such pull request, and queue it only afterward.

**A pull request is in the queue although its Claude Approvals check hasn't finished.**
Entry is GitHub's decision, made by its own rule. It normally follows the passing of the required checks, but a pull request can get in while the check is still running. Watch the result, and take the pull request out of the queue if the check doesn't pass.